**Q: Does plugin-dev's sample security review command for Claude Code rank what it finds by severity? That's my recollection, but I'd like to confirm.**

Your recollection is right. The `/security-review` example in the plugin-dev plugin's command-development skill (anthropics/claude-plugins-official) ends with "Prioritize issues by severity." For each issue, it asks Claude for the file and line number, a severity of Critical, High, Medium or Low, a description of the vulnerability and a recommended fix.

It checks for SQL injection risks, cross-site scripting (XSS), authentication/authorization issues, insecure data handling, and hardcoded secrets or credentials. The command also covers practices: input validation, correct output encoding, secure defaults, safe error messages and logging without sensitive data. Its frontmatter sets `allowed-tools: Read, Grep` and `model: sonnet`.